**Q: Console side is finished. Which `with:` inputs does claude-code-action need for federated login?**

Workload Identity Federation, which exchanges the workflow's GitHub OIDC token for a short-lived Anthropic access token, uses three inputs on `anthropics/claude-code-action@v1` and sometimes a fourth. Pass `anthropic_federation_rule_id` (the `fdrl_...` rule ID), `anthropic_organization_id`, and `anthropic_service_account_id` (the `svac_...` ID). The fourth, `anthropic_workspace_id` (a `wrkspc_...` ID), is optional when the federation rule targets a single workspace.

```yaml
- uses: anthropics/claude-code-action@v1
  with:
    anthropic_federation_rule_id: fdrl_xxxxxxxxxxxx
    anthropic_organization_id: 00000000-0000-0000-0000-000000000000
    anthropic_service_account_id: svac_xxxxxxxxxxxx
    # Optional when the federation rule targets a single workspace:
    anthropic_workspace_id: wrkspc_xxxxxxxxxxxx
```

The job must also grant `id-token: write` so that the action can fetch the GitHub OIDC token.